The Computer Use Best Practices quickstart, part of Claude Quickstarts on GitHub (anthropics/claude-quickstarts), demonstrates common patterns for building more reliable and cost-effective computer-use agents. The patterns are explicit tool definitions, correct image sizing and pruning, prompt caching, server-side compaction, batched tool calls, a sandboxed shell, and trajectory recording. It pairs with Anthropic's computer-use best-practices guide, published at claude.com/blog/best-practices-for-computer-and-browser-use-with-claude.